Since a teacher who uses OpenSciEd already owns its lessons, a new plan should add to them without duplicating them; even a light adaptation of an OpenSciEd lesson is ruled out. The Learning Commons Knowledge Graph's OpenSciEd materials serve to show the phenomenon, practices and routines used for the standard, and the investigation and discussion sequence that Claude writes must be original while reaching the same three-dimensional learning another way. This is the "OSE-confirmed" branch of the science reference in the `k12-lesson-plan-creation` skill (anthropics/k12-teacher-skills).